A curriculum writer studying how Anthropic's skills for teachers are built asks how long the teacher-facing document may be, and what should be trimmed first when a draft runs over.

In the ELA reference of the `k12-lesson-differentiation` skill, the teacher plan (`id: teacher_plan`) has a maximum of 3 pages. Its length budget is about 1,200 words rendered, which the reference describes as the 3-page cap in practice. When the plan runs long, Claude is told to tighten the tier sections and the overview first. The closing parts, called the closers, are touched only after that: Flexible Grouping, Why this works, and Next Steps. This single plan covers all levels in one document, separate from the three student-only materials.